No download code and no `tool_result` block are needed from the application when Claude fetches a URL through the Claude API. The API performs the retrieval itself while handling the request and places the content in the conversation. A tool that works this way is called a server tool, and the web fetch tool is one of them.